**Q: I want per-model cache numbers when server-side fallback switches models on the Claude API. Does the response break those out, or only plain input and output?**

It breaks them out. In server-side fallback (beta), which retries a refused request on another model, `usage.iterations` records each attempt separately. Every entry has a `type`, a `model` and four counts that belong to that attempt alone: `input_tokens`, `output_tokens`, `cache_read_input_tokens` and `cache_creation_input_tokens`. An entry for a declined attempt looks like this:

```json
{
  "type": "message",
  "model": "claude-fable-5",
  "input_tokens": 535,
  "output_tokens": 0,
  "cache_read_input_tokens": 0,
  "cache_creation_input_tokens": 0
}
```

An entry for a fallback model that answered has the same fields with `"type": "fallback_message"`. Group the entries by `model` to get cache reads and cache writes per model.